The `forecaster` subagent in the StockPilot workshop's `forecasting` skill returns JSON with four fields, `{forecast_qty, confidence, method, flags}`. The skill's worked example shows one such reply:

```json
{"forecast_qty": 2100, "confidence": 0.41, "method": "baseline_mean_no_comparable_promo", "flags": ["promo_uplift_uncertain"]}
```

The main agent is told to parse this output strictly. If the JSON is malformed, the skill says "that's an error, not something to guess around," so the agent should not try to infer what the subagent meant.